**Exactly 28 days, or at most 28?**

*My notes say "EFS sealed data: guaranteed 28 days minimum, counted from when it lands in the bucket." Correct?*

Both parts need fixing. For Enterprise Frontier Safeguards (EFS, currently in beta), the retention period for Sealed Safety Data is "up to 28 days," which is a ceiling and not a promised minimum. It's also measured from when you send the request, not from when the data reaches your storage. Sealed Safety Data means the prompts, responses, and model reasoning encrypted in Anthropic's format.

Physical removal has its own details. In Amazon S3 on Claude Platform, old versions and some objects stay longer. In Google Cloud Storage, lifecycle rules delete an object after it's 28 days old and permanently remove it at least a day later.